**Q: My custom skill does the number crunching, but my team wants the result as an Excel workbook. How do I get Claude to deliver a spreadsheet through the API?**

List your custom skill and Anthropic's pre-built Excel skill, `xlsx`, together in one request. The Claude Cookbook notebook "Building custom Skills for Claude" (October 15, 2025) does this in Python for its Financial Modeling Suite example, using the `container` parameter of `client.beta.messages.create(...)`:

```python
container={
    "skills": [
        {"type": "custom", "skill_id": modeling_skill_id, "version": "latest"},
        {"type": "anthropic", "skill_id": "xlsx", "version": "latest"},
    ]
}
```

Your skill has the type `"custom"` and the ID returned when you uploaded it. The Excel skill has the type `"anthropic"`. The same beta request also includes the `code_execution_20250825` tool and the betas `code-execution-2025-08-25`, `files-api-2025-04-14` and `skills-2025-10-02`.